A PHP storefront for custom greeting cards keeps the agent's in-progress verse in one variable. The developer assumed the library would sort fragments by message, and now has no way to tell which finished message a partial verse belongs to.

In Claude Managed Agents (beta), the PHP, Python and TypeScript accumulator helpers for event deltas handle only the content-block `index`. The application keeps the map from event `id` to preview and folds each delta into the entry for its `id`. The Go, Java, Ruby and C# helpers do that keying themselves. In Python, the map looks like this:

```python
previews: dict[str, BetaManagedAgentsAgentMessageEvent] = {}

# on event_delta
preview = accumulate_managed_agents_event(previews.get(event.event_id), event)
if preview is not None:
    previews[event.event_id] = preview
```

The storefront needs the same structure in PHP. The buffered `agent.message` carries the same `id` as its preview, so it identifies the entry to replace.